Two brothers who own a tree-trimming business are curious whether nearby cities put this work out to bid. Neither wants to enter card details just to find out, so they ask what they can try without paying.

Civic IQ, a Claude marketplace listing for companies that sell to US state and local government, requires a Civic IQ account but offers a free plan with no credit card. That plan includes three things: RFP search, signal search and limited contact lookups. RFPs are requests for proposals, and pre-RFP signals are projects that agencies discuss in public council and board meetings.

Five features sit in the paid plans: vendor spend, contracts, nearby agencies, digest workspaces and alerts. So the brothers can search for tree-trimming RFPs on the free plan. Listing the agencies near their yard, or getting new results by email, would require a paid plan.